A bakery chain's ordering assistant runs on Claude, and its in-house monitoring gateway rejects any call without a key. The developer's first idea is to tuck the key into the gateway's address.

Claude Platform's OpenTelemetry export has a specific place for it. When adding a destination in the Claude Console, which is the configuration telling the Claude API where to send traces and how to authenticate, he selects **Custom** as the **Provider** for an unlisted platform and fills in **Request headers**. The API sends those headers with each request to the destination. For a gateway that takes a bearer key, the header name is `authorization` and the value is `Bearer YOUR_OBSERVABILITY_API_KEY`.

Credentials go only in header values, so the URL idea is out. The Console doesn't show the values again after he saves, so he can't read the key back from there later.